`sshHostAllowlist` is a Claude Code managed settings key that lists hostname patterns for Claude Desktop SSH sessions. Desktop refuses to connect to a host if the `hostname` that `ssh -G` prints for it matches no pattern. The jump hosts that Desktop checks have to match a pattern as well.

```json
{
  "sshHostAllowlist": ["*.devboxes.example.com", "bastion.example.com"]
}
```

This list allows `devboxes.example.com`, its subdomains, and the host `bastion.example.com`. The setup applies to users who sign in to Desktop with a Claude account.